# Reply to a colleague: checking a Kustomize-deployed MCP tunnel

> We deployed our Claude Enterprise MCP tunnel with Kustomize under the name `tools-tunnel`. I searched the log right after it started and got nothing. Which checks apply to us?

Start by looking at the tunnel's page in claude.ai. A **Beta** badge, a **Beta token**, or the absence of a **Connect tokens** section marks a research preview tunnel. The checks below cover such a tunnel only on release 3.0.0 or later. If yours is on an earlier release, upgrade from research preview or contact your Anthropic account team.

Kustomize falls under `kubectl apply`, which, like Argo CD, borrows the Helm instructions wherever it has none of its own. Those instructions assume `values.yaml` and the name `mcp-tunnel` unless a step says otherwise. Your install has a different name, so `tools-tunnel` takes the place of `mcp-tunnel` in every step and command. The label `app.kubernetes.io/component=gateway` selects the pods, and `-c` chooses the log, here the tunnel client's:

```bash
kubectl -n tools-tunnel logs -l app.kubernetes.io/component=gateway -c tunnel-client --prefix --tail=-1 |
  grep -E "relay authenticated|at capacity"
```

Using `-c mcp-proxy` would give you the proxy's log instead.

The phrase `relay authenticated` shows that Anthropic accepted the connect token. Seeing no lines in the first seconds only means that you should run the search again. What comes back decides the next move:

1. The phrase still doesn't appear: troubleshoot it as a tunnel client that never connects.
2. The lines appear, but one of your route names isn't among them: add that route.
3. The lines list all of your route names and nothing says `at capacity`: the log check passes, though it doesn't prove a current connection or a correct domain and certificate.